# Decision guide: controlling what carries between Claude chats

Claude's memory is on by default for Free, Pro, Max and Ultra plans on the web, Claude Desktop and Claude Mobile. Owners decide whether it is available on Team and Enterprise plans. For classic projects, choose the control that matches your aim.

**You want every chat in a project to use the same material.** Upload it to the project knowledge base, using the "+" button on the right side of the project's main page. Documents, text files and code snippets placed there serve as context for all the project's chats. Without that step, context is not shared from one project chat to another.

**You want Claude to bring in what it remembers from your other chats.** Within a project, Claude uses the project's own memory alongside your memory from chats outside projects. It leaves out memory from other projects.

**You want a project's memory to stay apart.** New memory is saved to the project, and with memory turned on, Claude can reference it in chats outside projects as well. To separate it, go to the project's page and turn off "Use account memory" under Memory.

**You want one chat with no memory at all.** Open the "+" menu and turn off "Memory" before you send the first message. This works both inside and outside projects. A project chat begun this way neither reads from the project's memory nor adds to it.

| Scope | Control |
|---|---|
| All chats in a project | Project knowledge base |
| One project's memory | "Use account memory" |
| A single chat | "Memory" in the "+" menu |